File checks can end with no notice on the Inference hooks settings page when a Claude Enterprise organization changes plans. After such a move, the beta file settings are hidden and unusable, and **Check prompts and tool calls**, the switch that sends prompts to the AI security server, can't be turned off. The plan with these restrictions is the HIPAA-ready Enterprise plan. A few other organization types likewise lack the file settings and the ability to disable that switch.